**PR's already open and reviewed. How do I get Claude Code to just handle the comments and failing checks, no second review?**

Use `/steward`. In your local clone, check out the branch of the open pull request, which has to be your own, and type `/steward` at the Claude Code prompt. The command skips the review that `/ship` runs and starts a watch, which is Claude's ongoing work on the pull request: failing checks, merge conflicts, and reviewers' comments.

Before you leave a watch unattended, consider who has access to the repository. Run one only where you trust everyone who can merge to the base branch or push to your branch, because any of them can run programs on your computer with your credentials.